The material behind a legal brief is usually spread over an inbox, a calendar, a task tracker, chat, and the store where reviews and decisions are kept. Connecting each of those tools in Claude Cowork gives one skill the ability to read across the whole set. The skill is `/brief`, and a user gets it by adding the Legal plugin.